During a code review of a recipe-planning app, Xavier Clark spots `context-management-2025-06-27` in a Python call to the Claude API. He reads the digits as a deadline and opens a ticket warning that the feature has expired.

```python
client = Anthropic()

response = client.beta.messages.create(
    model="claude-opus-5-6",
    max_tokens=1024,
    messages=[{"role": "user", "content": "Suggest a dinner using lentils"}],
    betas=["context-management-2025-06-27"],
)
```

The string is a beta feature name, which enables an experimental feature, here context editing. Claude API beta names typically follow `feature-name-YYYY-MM-DD`, and the trailing date indicates when the beta was released. In this case it marks June 27, 2025 as the release date.

Beta features can be deprecated or removed, but the suffix records the release. To learn whether the beta has changed since then, Xavier should read the release notes, where updates to beta features appear.